**`ANTHROPIC_DEFAULT_OPUS_MODEL` with an Amazon Bedrock custom model ARN**

`ANTHROPIC_DEFAULT_OPUS_MODEL` sets the model behind Claude Code's `opus` alias, and on Amazon Bedrock its value can be a custom model ARN. Its three companion variables then give the `/model` picker row a friendly name and a description and declare which capabilities the model supports:

```bash
export ANTHROPIC_DEFAULT_OPUS_MODEL='arn:aws:bedrock:us-east-1:123456789012:custom-model/abc'
export ANTHROPIC_DEFAULT_OPUS_MODEL_NAME='Opus via Bedrock'
export ANTHROPIC_DEFAULT_OPUS_MODEL_DESCRIPTION='Opus 4.7 routed through a Bedrock custom endpoint'
export ANTHROPIC_DEFAULT_OPUS_MODEL_SUPPORTED_CAPABILITIES='effort,xhigh_effort,max_effort,thinking,adaptive_thinking,interleaved_thinking'
```